The owner of a logistics company reads the first summary her advisers plan to send to buyers and objects that it leaves out half of what makes the business good. She wants three more paragraphs added.

The teaser skill in Anthropic's Investment Banking plugin, found in the anthropics/financial-services GitHub repository, argues against adding them. A teaser is the anonymous one-page summary sent before an NDA (non-disclosure agreement) is signed, and the skill's notes say its job "is to generate interest, not close a deal", so it should be kept tight and compelling. The notes add: "Less is more — a good teaser makes buyers want to sign the NDA to learn more". By that standard, the advisers would leave the extra paragraphs out and judge the page on whether a buyer reading it would sign the NDA.